**Telling an upload's first call from its second in TypeScript**

A file upload from Claude to a connector takes two `tools/call` requests with the same arguments, so the arguments can't show which one has arrived. The difference is that the second adds `requestState` to `params`. Its presence doesn't prove that the bytes arrived, and the server still has to verify the value. For the experimental `io.modelcontextprotocol/files` extension, a TypeScript MCP server on `@modelcontextprotocol/server` 2.4.0 branches on `ctx.mcpReq.requestState()`, which is `undefined` for the first call.

```ts
const state = ctx.mcpReq.requestState();
const isFirstCall = state === undefined;
```